**Q: I've finished wiring PKCE into my Zoom OAuth flow. What should I check to know it actually works?**

The Zoom plugin's guide to PKCE (Proof Key for Code Exchange) lays out three tests. First, verify the format of the `code_verifier` (the random string your app keeps) and the `code_challenge` (its hashed form), meaning their lengths and permitted characters. Second, verify the SHA256 hashing by running a known verifier through your code and confirming that it produces the known challenge paired with it. Third, test the token exchange by sending a curl request to `https://zoom.us/oauth/token` with your authorization code and verifier. The first two tests are short JavaScript checks, and the third calls Zoom's token endpoint.